A subtitle studio's backend needs to start agent runs when an editor clicks a button, and its developer asks how little Terraform is needed to support that.

With the Anthropic Terraform provider (beta), a minimal Claude Managed Agents setup is one environment, one agent and two outputs:

```hcl
resource "anthropic_beta_environment" "dev" {
  name   = "my-dev-env"
  config = { cloud = { networking = { limited = {} } } }
}

resource "anthropic_beta_agent" "assistant" {
  name  = "Coding Assistant"
  model = { id = "claude-opus-5-6" }
  tools = [{
    agent_toolset_20260401 = {
      default_config = { permission_policy = { auto = {} } }
    }
  }]
}

output "agent_id" { value = anthropic_beta_agent.assistant.id }
output "environment_id" { value = anthropic_beta_environment.dev.id }
```

The two outputs matter because Terraform doesn't create sessions. The application starts them, or a deployment does on its schedule, so the configuration has to hand over the IDs that a session needs. The studio's backend takes `agent_id` and `environment_id` and starts each session itself.